**Q: I installed my Claude Code mod myself on my Enterprise login. It validates fine, but its `telemetry.log` hook never fires. I assumed any installed mod gets that event?**

Not in sessions that load the built-in guard, and Team or Enterprise logins are examples of those. On Claude Code v2.1.328 or later, if you or another user installs the mod, its telemetry hook doesn't run in those sessions.

The fix is to ask your organization's administrator to install the mod as the organization's own. Keep the required filter on the hook either way, since the mod fails `claude plugin validate` without it:

```js
on('telemetry.log', { to: 'collector' }, hook)
```